A catering order leaves Priyanka with a scanned receipt nearly as long as her arm, saved as one very tall picture. She needs details from both ends of it. For a really large image like this, the Claude Cookbook notebook on vision best practices (May 8, 2024) suggests splitting the picture into chunks and feeding each chunk to Claude. This works because Claude, called there as `claude-opus-5-5` through the Messages API, can accept and reason over several images in one prompt. Each chunk becomes a separate `image` content block in the same `user` message, followed by a `text` block with the question. Priyanka cuts her scan into three PNG files and sends them together with the Python SDK.

```python
import base64
from anthropic import Anthropic

client = Anthropic()

content = []
for path in ["scan_top.png", "scan_middle.png", "scan_bottom.png"]:
    with open(path, "rb") as f:
        data = base64.b64encode(f.read()).decode("utf-8")
    content.append({"type": "image", "source": {"type": "base64", "media_type": "image/png", "data": data}})
content.append({"type": "text", "text": "Output the name of the caterer and the total."})

response = client.messages.create(
    model="claude-opus-5-5",
    max_tokens=2048,
    messages=[{"role": "user", "content": content}],
)
```